**Keeping Claude Code's project context current**

New tools arrive in a workflow, teams pick up better patterns, and projects themselves change. Anthropic's November 25, 2025 guide cites those three shifts to explain why configuring Claude Code for a project should not be handled as a single setup step. It recommends continued customization instead, so that the context file evolves along with the codebase. That continually maintained file is CLAUDE.md.